**I raised my reminder to turn 4, and now it fires even when the model already used the advisor on turn 1. I only inspect the latest response. What did I miss?**

Your check forgets earlier turns. Keep a flag that stays true once any response contains an advisor call. With Claude's advisor tool (beta, header `advisor-tool-2026-03-01`), the executor model's call to the advisor model shows up as a `server_tool_use` block named `advisor`. In Python, set `advisor_called = False` before the loop and update it after every response:

```python
advisor_called = advisor_called or any(
    block.type == "server_tool_use" and block.name == "advisor"
    for block in response.content
)
```

The leading `advisor_called or` carries the result forward across turns. Send the reminder message only while the flag is still false.